A detailed execution plan with risk mitigation and rollback strategies is the end product for someone moving Terraform-defined Google Cloud Platform (GCP) resources to Amazon Web Services (AWS) with one Claude marketplace plugin. To get there, the resources described in Terraform are analyzed, matched to AWS equivalents under a re-platform strategy, and priced with live AWS pricing data. The plugin doing this work is Migration to AWS (migration-to-aws), listed on claude.com.